An agent should keep going for as long as Claude Fable 5.1 asks for tools and stop when it does not. In Python, the loop body under `while True` saves the reply before deciding, so the final assistant turn also lands in the history. The reply is stored exactly as the Claude API returned it, thinking blocks included. With `response` as the latest API result and `messages` as the history, the exit test is `response.stop_reason != "tool_use"`.

```python
messages.append({"role": "assistant", "content": response.content})
if response.stop_reason != "tool_use":
    break
```